**I left `"user"` out of `settingSources` in my Claude Agent SDK app, so nothing in `~/.claude/settings.json` should matter. Why are sandboxed commands still blocked from some credentials?**

Two kinds of entries in that file survive the exclusion. When the command sandbox runs, Claude Code applies the `deny` entries under `sandbox.credentials` and keeps the `mask` entries under `credentials.files` as restrictions, even if `settingSources` (`setting_sources` in Python) excludes user settings. Claude Code uses them in one direction only: they narrow what sandboxed commands can access. Changing the setting sources won't lift them. To disable these restrictions, remove the entries from `~/.claude/settings.json`.